After changing how a hand-written helper sends its request, a developer on the Anthropic SDK for Rust wants proof that the right request goes out. A second check has to pass even when the crate is built without the reqwest HTTP client.

The CLAUDE.md of anthropics/anthropic-sdk-rust gives a tool for each need. A test of what goes on the wire starts a scripted server from `tests/support` and asserts on the request it got. A test that must also run without reqwest uses `transport::mock`, with `MockHttpClient` for the answers and `InstantSleep` for the waits.

Where a test belongs depends on the code under test. Hand-written tests are for hand-written code, such as this helper. Generated code is tested by generated tests, so a test of it is added in the generator.